If Claude Fable 5 is missing from Claude Code in a Claude Enterprise organization that has zero data retention (ZDR) for Claude Code, the reason is its retention requirement. It belongs to the Covered Models, the group of models needing 30-day data retention, and Claude Code can't use them under ZDR without express authorization from Anthropic for that organization. Apart from that case, the HIPAA configuration, which brings locally run Claude Code and Cowork sessions under the Business Associate Agreement (BAA), makes these models available in both products and covered under the BAA.